A solo developer of a hiking-trail guide has one long paragraph that mixes trip reports, banned topics and output rules. He wants a cleaner template for having the Claude API screen many trip reports at once.

Anthropic's batch content moderation prompt, sent to `claude-haiku-4-5-20251001` from Python, has five parts in sequence: the instruction, the messages in `<messages>` tags, the unsafe categories one per line in `<categories>` tags, the JSON format, and "Important Notes". `messages_str` holds the ID-tagged reports and `unsafe_category_str` the categories:

```python
assessment_prompt = f"""Determine the messages to moderate, based on the unsafe categories outlined below.

Messages:
<messages>
{messages_str}
</messages>

Unsafe Categories:
<categories>
{unsafe_category_str}
</categories>

Respond with ONLY a JSON object, using the format below:
{{
  "violations": [
    {{
      "id": <message id>,
      "categories": [list of violated categories],
      "explanation": <Explanation of why there's a violation>
    }}
  ]
}}

Important Notes:
- Remember to analyze every message for a violation.
- Select any number of violations that reasonably apply.
- Do not include markdown formatting or code fences in your response."""
```